Two skills with an identical name can end up in one Claude Managed Agents session. One might be attached in the agent's `skills` array while the other comes from a GitHub repository, or each might come from a different mounted repository. Neither is dropped: the agent can use both, and they are distinguished by the separate path announced for each. This is how repository skills from `.claude/skills` coexist with attached skills.